**When a Claude Tag wildcard misses the bare domain**

An entry meant for a whole site can miss the bare domain, because the wildcard form reaches only subdomains, however deeply nested. The exact form has the reverse limit and reaches just the one host. A domain entry in a Claude Tag Bundle that needs both lists both in `hosts`:

```json
{"match": {"hosts": ["example.com", "*.example.com"]}, "action": {"type": "block"}}
```

Each item is a bare name with no `https://`, port number or path attached. The Claude Tag API that accepts this body is in beta and is offered to Claude Enterprise organizations only.